A cited page that sits behind a login or paywall, answers with a 404, 403 or bot-block, is parked, or needs JavaScript to render fails verification under one example rubric for Outcomes in Claude Managed Agents (beta). The grader cannot rescue it with a mirror, a repost or a search snippet, since the cited URL itself must load through `web_fetch`. In this Claude Cookbook rubric such a citation is labeled DEAD, and LIVE is reserved for URLs that directly return the readable page.